**First attempt, no retries, and the Claude Tag API still answers `credential_already_exists`. What should I check before touching anything?**

Read the credential whose ID is in `error.details.credential_id`. The Claude Tag API (beta, Claude Enterprise organizations only) returns this `409` when another credential in the Bundle has the same `allowed_hosts` and `path_prefixes`. Since you didn't resend an add request, that credential might hold a secret that belongs to someone else, and you can't restore the secret once you change it. Look at it first, then decide whether yours should replace it.

If the refused call was an update to one of your credentials, that credential still has its old hosts and paths. The new values weren't applied.